# Design note: an unpause button for deployments on Google Cloud

**Goal.** An internal dashboard needs a button that unpauses a Managed Agents deployment on Google Cloud (Anthropic managed) and then displays the result. A deployment is an agent's configured instance: it attaches an environment, credentials, initial events and an optional schedule so that the agent can run autonomously.

**Request.** The button triggers the beta Unpause Deployment endpoint. On this platform the URL carries the Google Cloud project and the workspace ID, so both belong in the dashboard's configuration. The bearer token is printed by `gcloud`, and the body is empty.

```bash
curl https://claude.googleapis.com/v1/projects/$ANTHROPIC_GOOGLE_CLOUD_PROJECT/locations/global/workspaces/$ANTHROPIC_GOOGLE_CLOUD_WORKSPACE_ID/invoke/v1/deployments/$DEPLOYMENT_ID/unpause \
    -X POST \
    -H 'Content-Length: 0' \
    -H 'anthropic-version: 2026-10-21' \
    -H 'anthropic-beta: managed-agents-2026-04-01' \
    -H "Authorization: Bearer $(gcloud auth application-default print-access-token)"
```

**Display.** The call returns a `BetaManagedAgentsDeployment` object, so the result view draws on that response. The example object's top-level fields are `id` (`depl_...`), `agent`, `archived_at`, `async_tools`, `created_at`, `description`, `environment_id` (`env_...`), `initial_events`, `metadata`, `name`, `paused_reason`, `resources`, `schedule`, `status`, `type`, `updated_at`, `vault_ids` (`vlt_...`) and `budget`. The summary row shows `name`, `status` and `updated_at`, and a detail panel shows the rest. Because a schedule is optional, the panel does not assume that every deployment has one.

**Showing the instruction.** Operators want to see what the agent is asked to do. In the example object that text sits inside `initial_events`, in a `user.message` event with text content blocks:

```json
{"type": "user.message", "content": [{"type": "text", "text": "Compile yesterday's orders into report.md."}]}
```

Both `initial_events` and `content` are arrays, so the panel loops over events and then over blocks, printing each block's `text`.